A webhook endpoint is the address where a Zoom Team Chat integration receives webhook requests, and it should have rate limiting, which restricts the pace at which requests are accepted. The instruction reads "Add rate limiting on your webhook endpoint." It is listed as an operational practice on the "Security Best Practices" page of the team-chat skill in the partner-built Zoom plugin, within the GitHub repository anthropics/knowledge-work-plugins.